`interleaved-thinking-2025-05-14`, the beta for thinking between tool calls under deprecated extended thinking, can be sent on any model on five platforms: the Claude API, Amazon Bedrock (`bedrock-mantle`), Claude Platform on AWS, Claude Models on Google Cloud (Anthropic managed), and Claude Models on Google Cloud (Google managed). Where it has no effect, as on Claude Opus 4.6, these platforms ignore it. Amazon Bedrock (`bedrock-runtime`) expects the beta in the `anthropic_beta` array of the request body:

```json
"anthropic_beta": ["interleaved-thinking-2025-05-14"]
```